**`joinSession` in the Zoom plugin's Vue 3 Video SDK example**

`joinSession` is the function that enters a Zoom Video SDK session in the Zoom plugin's Vue 3 component. It returns early without a client. Otherwise it awaits `join` with the `topic`, `signature` and `userName` props, stores the result of `getMediaStream()` in the `stream` ref, sets `isJoined` to true and refreshes the participants list through `updateParticipants()`.

```typescript
const joinSession = async () => {
  if (!client.value) return;

  await client.value.join(props.topic, props.signature, props.userName);
  stream.value = client.value.getMediaStream();
  isJoined.value = true;
  updateParticipants();
};
```